Extra tokens, extra round trips and longer elapsed time are the price of an agent loop that takes more turns than it needs. With Claude Fable 5.1, those surplus turns can come from the model sending independent tool calls one at a time in coding or computer-use work. The answers are just as good either way. A developer who prompts Claude Fable 5.1 to batch its independent calls is therefore saving tokens and time, and should not expect the change to improve the result itself.